Should a developer who saved money by keeping the prompt cache warm on Claude Sonnet 5.5 or Claude Opus 5.5 carry that strategy to a smaller model? The saving depends on those models' 0.05x cache read rate. Where reads cost 0.1x the input price, every keep-alive refresh costs double relative to input price. Claude Haiku 5.5 is priced at 0.1x, so it uses the any-model rules: the 5-minute default for rapid turns or frequent hour-plus gaps, and the 1-hour duration once about 1 gap in 20 falls between 5 minutes and an hour and few run longer.